**Where do the name and MIME type go in a Claude Files API upload from Go? All I have is a reader.**

They go into the `anthropic.File` helper. In the Claude API Go SDK, the `File` field of `anthropic.FileUploadParams` accepts an `io.Reader`. Wrap your reader as `anthropic.File(reader, filename, contentType)`, and the helper attaches the filename and content type that the multipart encoding of the upload uses.

```go
meta, err := client.Files.Upload(ctx, anthropic.FileUploadParams{
    File: anthropic.File(reader, "report.pdf", "application/pdf"),
})
```

The arguments run in that order: reader first, filename second, content type third. A plain text file would take `"text/plain"` as its content type. This call uses `client.Files` with no beta header, which requires SDK 1.65.0 or later.